Spend is the Claude Enterprise rollout decision that deals with caps and escalation. The administrator holding the Owner role is involved, along with those who can commit budget for the rollout, such as a finance partner or the executive whose line item it is. From the Owner, they need the proposed caps and the usage story behind those caps. Spend is one of two decisions that usually land with someone other than the Owner.